A hotel group runs Claude Enterprise as a parent with three child organizations, one per brand. Kwabena, the group's Primary Owner, wants head office to see conversation records for every brand, while one brand's analyst sees only that brand's.

The Compliance API handles this through key scope. The Primary Owner enables the API, and each access key gets its scope when it is created. Kwabena creates one key covering every organization under the parent for head office. He then creates a second key scoped to a single child organization for the analyst, since a Primary Owner's scope is a per-key choice at creation rather than something fixed by role. A key created by an Owner is narrower: it covers that Owner's organization only, so a brand's Owner cannot produce a group-wide key.